**What permissions does my Zoom app need to work with cloud recordings? I want to download some and clean up others.**

You need both of the scopes that the Zoom plugin's REST API recordings reference lists as required. That reference belongs to the plugin's rest-api skill in Anthropic's knowledge-work-plugins repository. A scope here is a named permission for a kind of API action. The `recording:read` scope covers viewing and downloading recordings, and the `recording:write` scope covers deleting them. For your case, the downloads fall under `recording:read`, while cleanup calls such as the following fall under `recording:write`:

```bash
DELETE /meetings/{meetingId}/recordings
```